Writing an inventory of the team's tooling, an analytics manager wants to record how many data source connections a Claude Code plugin handles, and two colleagues have handed him different numbers. Both read the marketplace listing for Oracle AI Data Platform Workbench Spark Connectors correctly, because the listing states two counts. Its short summary says 26 connector skills, spanning Oracle, OCI, SaaS, JDBC, object storage, streaming, REST, Excel and multi-cloud data sources, and it adds that dedicated DB2 and Azure SQL guidance is included. The longer description on the same page gives 18 connector skills instead. The listing does not explain the difference. For his inventory, the accurate entry quotes both figures and notes where each appears: 26 in the summary, 18 in the detailed description of the plugin.